**Authentication in desktop extensions**

Desktop extensions, which are installable packages that run Model Context Protocol (MCP) servers locally for Claude Desktop, use the user's existing single sign-on (SSO) and browser sessions automatically. No token management is required. The credentials involved stay securely on user devices.